**Q: Building my Claude model × effort grid for a cost search. Does the most capable model available simply become row one?**

Not by default. In a staircase walk (model tiers as rows, effort notches as columns), a frontier tier above the default top row, where one exists, sits outside the grid as an extension. It has repeatedly priced above the top row's medium-effort cell, so treat it as a quality probe and not as a cost candidate.

That role is not permanent. The cost-plausibility screen decides it for each workload: it projects the tier's low-effort cost and moves the tier out only when the evidence is overdetermined. When in doubt, the tier stays in the grid.